# The MCP connector, platform by platform

Availability of the MCP connector depends on the platform and the product, while the choice of model places no limit on it. All models are supported, and the feature is in beta on each of them. The connector lets Claude use tools on remote Model Context Protocol (MCP) servers, through either the Messages API or Claude Managed Agents. A Messages API request that uses it must include a beta header, the mechanism that grants access to experimental features before they join the standard API.

| Platform | Messages API | Managed Agents | Messages API beta headers |
| --- | --- | --- | --- |
| Claude API | Beta | Beta | `mcp-client-2026-11-21`, `mcp-client-2026-09-15`, `mcp-client-2025-11-20` |
| Claude Models on Google Cloud (Anthropic managed) | Beta | Beta | `mcp-client-2026-11-21`, `mcp-client-2026-09-15`, `mcp-client-2025-11-20` |
| Claude Platform on AWS | Beta | Beta | `mcp-client-2026-11-21`, `mcp-client-2025-11-20` |
| Microsoft Foundry | Beta | Not listed | `mcp-client-2026-11-21`, `mcp-client-2025-11-20` |

Reading down the Messages API column shows the widest coverage, since all four platforms offer the connector there. Managed Agents covers three of them, for all models. Microsoft Foundry is the exception, with the Messages API as its only listed route.

The header column splits the platforms differently. Two values, `mcp-client-2026-11-21` and `mcp-client-2025-11-20`, are valid everywhere, so either one serves a codebase that targets several platforms. The middle value, `mcp-client-2026-09-15`, belongs to the Claude API and the Anthropic-managed Google Cloud offering alone.

Claude Platform on AWS illustrates how the two splits differ. It sides with the Claude API on Managed Agents support, yet it shares Microsoft Foundry's shorter header list.